**`bedrock-runtime` and `bedrock-mantle` side by side during ZDR setup**

Amazon Bedrock has two endpoints that matter when a company prepares an AWS account to offer zero data retention (ZDR) on Claude models to its customers. The goal on both is the retention mode `none`, which blocks any model that would store requests or responses. The tools differ.

*Checking a model.* Only `bedrock-mantle` has the request described under "Check a model's effective mode and allowed modes" in AWS's data retention guide. Finding `none` in `allowed_modes` clears the model for ZDR in your account. If `none` is absent, the mode stays unchanged and you contact your Anthropic account team. A model that the request can't find is tested after the mode is set, since it might be offered on `bedrock-runtime` alone.

*Noting the current mode.* You record it so that you can set it again after a failure. For `bedrock-runtime`, the AWS CLI shows it:

```bash
aws bedrock get-account-data-retention --region us-east-1
```

*Setting the mode.* Neither endpoint's setting carries over to the other. After changing `bedrock-runtime`, you still send the `bedrock-mantle` request under "Set account-wide data retention in a specific Region" in the same guide, with the mode `none`.

*Projects.* On `bedrock-mantle`, a project with its own mode follows that mode instead of the account's. Change every such project individually.

*Limits shared by both.* The work happens in each AWS region in use, and only in accounts that have ZDR. An account or project that serves Claude Fable keeps its mode, because `none` can block that model; contact the account team instead. Where Enterprise Frontier Safeguards is set up for the account or a project, ask the account team first.